Claude Models on Google Cloud comes in two offerings that treat image input differently. The Google managed offering accepts base64 image sources only and provides vision through the Messages API. The Anthropic managed offering has no base64-only restriction and supports vision in the Messages API as well as in Claude Managed Agents. All Claude models accept images on either one.